Northwind Media's sample "Community Content Policy", part of the content moderation recipe in Anthropic's claude-cookbooks repository, contains rules whose outcome depends on context as well as on the content itself. Clause 1.2 turns on where the text appears: "Profanity is removed in news comments; in forums it is flagged for moderator review instead." Clause 3.2 turns on who posted it: "Links posted by new accounts are flagged for review before publication."